An Owner at a retail chain tightens the limit on how much effort staff may select for the company's default Claude model. Later she looks at Organization settings > Models again and finds that the starting effort level, which she never touched, has dropped too.

This is how the two Claude Enterprise settings interact. The effort cap is the highest effort level the organization lets members select for a model. The default effort level is where new conversations on the default model begin. The default can't be higher than the organization's cap for the default model, and when the cap is lowered below the current default effort, the default is lowered to match. An Owner who wants a higher default effort needs the cap for that model to be at least that high.